An integration test for a wedding-seating planner sends a cancel signal to its agent and then looks for that signal in the session's event list. The test fails only when the session has already spent its allowance.

The cancel signal is a `user.interrupt` event on Claude Managed Agents (beta), and the allowance is a session budget. When all threads are paused at the cap, the platform accepts the interrupt but leaves it out of the event list. It also stops no thread, since each one is paused already. The test shouldn't expect the event in this state, and only changing or removing the budget lets the session continue.

Open workflow runs are the exception: the interrupt can pause them. A run paused that way doesn't resume with the budget update and needs a `user.message` afterward asking the agent to continue its runs.